**Q: Our Claude Console organization already has credits we bought. If I link my Ultra plan, which balance gets spent first, and are the plan's credits reserved for my key?**

The plan's credits go first. For usage they cover, the monthly API credits from a Max, Ultra, or Team plan are spent before any credits you've purchased. They aren't reserved for you, though. Everyone with an API key in the linked Console organization draws from the same balance, so a teammate's requests use up the monthly credits just as yours do. To limit usage by project or teammate, you can set workspace spend limits in the Console.